Someone who uses a screen reader inside VS Code may wonder whether Claude Code's screen reader mode, which converts the terminal interface to linear text, has to be switched on first. There is a place in the editor where it isn't needed: the chat panel of the Claude Code VS Code extension. That panel supports screen readers without the mode, and the condition is running Claude Code v2.1.236 or later.